**DynamicWhere.ex: one name for a library and a plugin**

The name DynamicWhere.ex refers to two related things. The first is a .NET library for dynamic filtering, sorting, paging, joins and grouping on Entity Framework Core. The second is a plugin listed in the Claude marketplace, whose stated purpose is to help Claude write correct C# and JSON for that library. A developer's application uses the library, while Claude uses the plugin when it writes code for that application.

According to its marketplace listing, the plugin holds the complete API reference for the library. The reference is not kept as one undivided document. It is split by topic, and the listing gives the reason for that arrangement: Claude reads only what a task needs. The listing names four topics:

- queries
- field-level policies
- errors
- the reflection cache

The plugin's contents come to a single skill, and its name differs slightly from the plugin's. The skill is called `dynamicwhere`, written in lowercase and without the `.ex` ending. It is described as an API reference for the DynamicWhere.ex .NET library and for the library's Policies packages, so its coverage extends past the core library to those packages.

Three labels are therefore worth keeping apart. DynamicWhere.ex the library does the filtering, sorting, paging, joining and grouping on Entity Framework Core. DynamicWhere.ex the plugin is the marketplace entry that a user adds to Claude. The `dynamicwhere` skill is the one item that the plugin lists as included.